Sending files to a colleague and sharing a link to an analysis are the two ways teammates exchange Claude Science (beta) work, and the organization's setup decides which applies. File sending is the method in the Cowork-only setup, which also requires downloading your files and beginning a fresh task to continue anything from the closed standalone Claude Science app. Link sharing, along with resuming standalone-app work at the point you stopped, comes when the Team or Enterprise organization turns on **Chat and Cowork unified**.